**I finished Anthropic's "Building effective AI agents" guide and want to actually build something. What resources does it send people to?**

The guide points builders to the Claude Developer Platform for the models, tools and technical documentation needed to implement AI agents. There, Anthropic says, you can access comprehensive API documentation, implementation guides and prompt engineering techniques. It also recommends exploring Agent Skills to learn how to equip agents with specialized knowledge, workflows and tool integrations. Anthropic presents these resources as useful whether you are prototyping a first single-agent system or scaling to multi-agent architectures.